**Q: I already studied legal ethics for the MPRE, so I'm covered for California's ethics material too, aren't I?**

Not fully. The `bar-prep-questions` skill, from the Law Student plugin in Anthropic's claude-for-legal repository, notes that the two test different bodies of rules. The MPRE tests the ABA Model Rules, while California tests the California Rules of Professional Conduct.

According to the skill, the California rules diverge from the ABA Model Rules on confidentiality, conflicts and fees. Professional responsibility is therefore one of its listed divergence areas, and for a California professional responsibility question the skill treats California's rule as the correct answer.